**A tidy-up commit that sorts a list**

While cleaning configuration for a parking-permit service, a developer alphabetizes several lists and opens a pull request. One is `audiences` in the issuer entry, the single sign-on configuration of the team's self-hosted Claude Managed Agents server. The reviewer asks whether the order means anything.

It does, and that list should stay unsorted. The server's browser console checks each token against the first entry of `audiences`. The console signs people in through the identity provider application registered for the terminal login, so that application's audience has to be listed first.

Having the right audience somewhere further down isn't enough for the console, because the first entry is the one it checks. The reviewer should confirm that the terminal-login application's audience is still at the top before merging, then open the console and sign in to check.